Writing your own summarization prompt and compacting again are two further capabilities of compaction on demand, a beta Claude API feature in which Claude summarizes older turns on request. The custom prompt is for cases where the default summary drops something that a later turn needs, and it replaces the default prompt. Compacting again is for a conversation that already begins with a compaction block, the returned summary, and has grown long once more.